Suppose a teammate archives an agent's memory store while a dream is still reorganizing it. Dreams are the research-preview jobs in Claude Managed Agents that curate memory from a store and session transcripts. The 400 that rejects archiving a `pending` or `running` dream covers only the dream, so the store has no such protection, and the job fails with `error.type` set to `input_memory_store_unavailable`. Deleting the store produces the same error. Had the teammate deleted one of the input sessions, the value would be `input_session_unavailable`. Postpone such changes until the dream has finished.